**The Standard home for Cowork members from November 10, 2026**

The **Standard** home in Claude Desktop combines Chat and Cowork, the feature for longer tasks that Claude works through on its own. From November 10, 2026, Claude for Government members whose settings give them Cowork get this home in Claude Desktop 4.29.0 or later. For those members, turning off Chat or Advanced file analysis has no effect. Administrators change the home on the **Config** page of the admin portal, not with `desktopHome` in a device management profile.